# Troubleshooting: the Claude Approvals check says a pull request is too big

Claude Approvals evaluates GitHub pull requests against `.claude/approvals.yml` policy files and reports through the **Claude Approvals** check. Several results point to the size of the pull request.

**Title: Change too large to evaluate**
Under an enforced policy, GitHub lists the check as **Action required** when the pull request changes more files than Approvals can list. Split the pull request.

**A classifier's result is `incomplete`**
A classifier, such as `claude/code_review`, produces a result that a rule's condition can read. Approvals can evaluate a pull request with thousands of changed files, but at that size a classifier may return `incomplete`. Splitting the pull request gets you an answer from the classifier.

**Title: Too many commits to tell who wrote it**
This **Action required** result appears under an enforced policy when the pull request has more than 250 commits and a set of approvers excludes authors with `"!pr/authors"`, as in this one:

```yaml
seats: [{ count: 1, from: [humans, "!pr/authors"] }]
```

Have an author squash the pull request to 250 commits or fewer and force-push.

**Title: Too many policy files apply; split the change, or Policy files too large; split the change**
One pull request can involve at most 64 policy files, and together they can total at most 1 MiB. The count covers the policy files in the directories of the changed files and in all parent directories, leaving out the root policy file. Beyond either limit, the check can show **Action required** with one of these titles. Divide the pull request by directory, or cut the number or size of the policy files that it touches in this way.